To link a file added to a Claude Code session with the record of its upload, match IDs across two Compliance API activities from `GET /v1/compliance/activities`. The `platform_file_uploaded` entry and the `ccr_session_file_added` entry share one Files API ID, such as "file_01HX...". The match works only for files uploaded through the Files API, since the session entry leaves the ID out for any other file. On `ccr_session_file_added`, the field to read is `file_id`.